A Claude Desktop `.pkg` that is older than the app on a Mac changes nothing, yet macOS reports that the install succeeded. The success report is therefore no proof that the package replaced the app. Administrators of third-party (3P) deployments avoid this outcome by confirming, before they deploy, that the `.pkg` is at least as new as the installed copy of Claude Desktop.